**Which endpoint creates a service account for my Anthropic org?**

Send a `POST` request to `/v1/organizations/service_accounts`. The full URL is `https://api.anthropic.com/v1/organizations/service_accounts`. This is the Create Service Account endpoint, one of the Claude API's beta organization (admin) endpoints, and it adds a new service account to the organization of whoever makes the call. A service account is a named workload identity that workload identity federation rules can target. The JSON body needs only a `name`, such as `ci-deploy-bot`. Authenticate with an OAuth access token that carries the `org:admin` scope, because this endpoint does not accept Admin API keys.